A warehouse-restocking agent sends one-turn reminders to Claude as system messages with `clear_at: "next_user_message"`, using the beta header `mid-conversation-system-clear-at-2026-08-21`. Its developer writes a cleanup step that deletes spent reminders from the stored conversation, assuming they are now clutter.

That step is unnecessary and harmful. The Claude API clears such a reminder itself when the next user message arrives, and Claude stops reading it. A user message holding nothing but `tool_result` blocks counts, so in a tool loop the reminder ends with the next batch of results.

Clearing happens on the API's side, and the developer's `messages` array should keep every reminder, cleared or not. On models with preserved thinking, where earlier reasoning is tied to what came before it, removing or rewording a reminder makes the thinking after it invalid. The one exception is a reminder holding something that must be removed.